**Q: Our app runs on phones and laptops, and each device holds its own Sign in with Claude tokens. My plan was to launch the login flow automatically whenever a refresh fails with `invalid_grant`. Seems friendlier, right?**

With tokens kept on each device, let the user start that sign-in instead. In the Sign in with Claude beta, a new sign-in with offline access (the approval that lets your app keep its access) ends the user's earlier tokens, including those on their other devices.

Picture the phone launching sign-in on its own. Once that completes, the laptop's refresh token has been replaced, and a replaced refresh token gets `invalid_grant` on refresh. So when the error arrives, treat the user as signed out on that device and offer something like a sign-in button, leaving the timing to them.